"Templates-first" is how the In-house path of the litigation-legal `/cold-start-interview` skill (anthropics/claude-for-legal) handles uploads: when the user provides an exemplar, Claude is told to read it and ask only about gaps. Pillar 1, Risk calibration, applies this by opening with a request for an existing risk-calibration memo, reserve-policy document or outside-counsel billing-guidelines doc. From a shared document Claude is to extract the severity bands, materiality thresholds and authority ladder. If nothing is shared, it walks the pillar question by question.